Claude Fable 5.2 (`claude-fable-5-2`) thinks before almost every reply when effort is set to `high` or higher. Effort is the Claude API setting for how many tokens Claude spends on the whole response, including how often and how deeply it thinks. With adaptive thinking, Claude decides per request whether to think, and at these effort levels Claude Fable 5.2 nearly always does.